# Five Misconceptions About Inference Hooks Responses

In Inference hooks, offered only to Claude Enterprise organizations, Anthropic asks your AI security server (an HTTPS service you host) for a verdict: JSON whose `action` is `"allow"` or `"deny"`. The beliefs below sound plausible and are wrong.

**"A 403 blocks the request."** Both outcomes travel with HTTP 200. Any other status is a webhook failure, and your organization's failure handling setting decides what happens. The same goes for a body that can't be parsed and for an invented action such as `"block"`.

**"A sloppy optional field voids my deny."** It does not. A `deny_reason` beyond 500 characters is truncated. A `reference_id` that exceeds 50 characters or strays outside `[A-Za-z0-9._:/-]` is dropped with no notice. The `action` is honored either way, and both fields may be null.

**"Extra keys break the schema."** Anthropic ignores fields it doesn't recognize, so a richer object is fine. Size is the real constraint: at most 64 KiB of the response body is read, and an oversized body is a webhook failure.

**"The caller behaves like a browser."** The response has to be uncompressed, redirects are not followed, and cookies are ignored.

**"Denying a file keeps all of its text away from Claude."** On a file frame, the request that Anthropic sends for a file check, a deny refuses that upload. Anthropic doesn't store the file or hand that copy to Claude. Text that the app reads on its own and sends with the message might still go through. The member also might not see your `deny_reason`, which differs from other frames.